A contractor joining a solar-panel installer's team can't get into the company's Google Cloud account to work on the proposal writer, and colleagues have run out of ideas. Since the proposal writer is built on Claude, the contractor wonders whether Anthropic can unlock things.

The product uses Claude Models on Google Cloud (Anthropic managed), the Anthropic-run Claude API that is reached through a Google Cloud project. Google Cloud controls access to it. For that reason, trouble with the Google Cloud account, or with access to the service, is a matter for Google Cloud Support, available at https://cloud.google.com/support. The same team answers billing questions. Anthropic Support covers a separate area, Claude itself, meaning the models, API errors, and rate limits, so an account or access problem like this one goes to Google Cloud.